Among the eight endpoints of the Spend Limits API, `GET /v1/organizations/spend_limits/effective` is the one that covers the whole membership of a Claude Enterprise organization. Its response holds one row per current member. Each row gives the effective spend limit (the limit that actually applies to that member), the `source` level of the scope hierarchy that the limit was resolved from, and `period_to_date_spend`. The call needs an Enterprise Admin API key carrying the `read:spend_limits` scope. Claude Platform (Claude Console) organizations cannot use this API.